**Decision guide: which computer use tool does my Claude model take?**

Computer use, in which Claude operates a desktop through screenshots, mouse and keyboard, has two request shapes. The current one is the computer toolset, `computer_toolset_20260801` (GA, no beta header). The earlier one is the `computer_20251124` tool. An older version, `computer_20250124`, also appears below. A single request cannot contain both the toolset and `computer_20251124`, so pick one form per request, by model and platform.

| Model | `computer_20251124` | Notes |
|---|---|---|
| Claude Opus 5 | Accepted | Takes the toolset too |
| Claude Opus 5.5 | 400 on the Claude API and Google Cloud, accepted on Amazon Bedrock | Toolset only on the Claude API and Google Cloud |
| Claude Sonnet 5.5 | 400 on the Claude API and Google Cloud, accepted on Amazon Bedrock | No platform accepts `computer_20250124` |
| Claude Opus 5.6, Claude Sonnet 5.6 | 400, Amazon Bedrock included | The earlier tools all fail, so use the toolset |
| Claude Fable 5.2, Claude Mythos 5.2 | Rejected except on Amazon Bedrock | `computer_20250124` is rejected everywhere |

For Claude Fable 5.2 and Claude Mythos 5.2, the toolset is accepted wherever computer use is offered. In the case of Claude Fable 5.2, that includes Claude Platform on AWS.

Amazon Bedrock is the exception that keeps `computer_20251124` usable on Claude Opus 5.5, Claude Sonnet 5.5, Claude Fable 5.2 and Claude Mythos 5.2. That exception does not extend to Claude Opus 5.6 or Claude Sonnet 5.6. Teams moving an agent to Claude Opus 5.5 can try their request and agent-loop changes on Claude Opus 5, because it handles either form.